**Change request: move the assistant service to Claude Platform on AWS**

*Current state.* The service calls the first-party Claude API. Anthropic bills and supports us, and we have direct access to the latest models and features.

*Proposal.* Switch to Claude Platform on AWS, an AWS route to Claude that Anthropic operates. It is distinct from Amazon Bedrock, which is partner-operated.

*Gains.* Cloud platform APIs, whether on AWS, Google Cloud or Microsoft Azure, are integrated with the provider's billing and IAM (identity and access management). Our Claude usage would tie into AWS billing, and we would authenticate with the platform's own credentials.

*Impact.*

- **Agents.** Claude Managed Agents is available on Claude Platform on AWS.
- **Other features.** Availability and timing vary by platform. Each feature we use needs a check against the platform's page.
- **Payloads.** Messages and Token Counting requests are supported up to 32 MB, down from 128 MB on the first-party API.
- **Tracing.** Responses add an AWS request ID, `x-amzn-requestid`, alongside the standard `request-id`. The log schema needs a second ID column.

*Defect found during review.* Our logger labels a call "default workspace" when the `anthropic-workspace-id` response header is missing. That inference is wrong. The Claude API includes the header, with a value like `wrkspc_01AbCdEfGhJkLmNpQrStUvWx`, even when the credential resolved to the organization's default workspace. The fix is to store the ID as received and compare it with the known default workspace ID. It should ship whether or not the move is approved.